**Q: Got "agent descriptions are too long" under the prompt in Claude Code. Does that mean some of my subagents were dropped?**

No, Claude Code still loads every agent. That text is the short form of this warning:

```text
Agent descriptions are over the 15.0k-token limit (~16.2k tokens) · ask Claude to trim agent descriptions in .claude/agents/
```

It means the combined descriptions of your subagents exceed an estimated 15,000 tokens. The limit applies to the total across agents. Each agent contributes its name plus the `description` field in its frontmatter, and the built-in subagents are excluded from the count. The number in parentheses, `~16.2k tokens` in this example, is the estimated total.